**Questions and answers on the commercial-legal profile template**

*What is the template?*
It is the structure that the cold-start-interview skill fills in when it writes a team's practice profile for the commercial-legal plugin, part of Anthropic's claude-for-legal repository.

*What headings does it contain?*
It opens with Who we are, Who's using this and Available integrations. Playbook, Escalation, House style and Outputs form the middle. Seed documents reviewed, Review preferences, NDA triage preferences and Playbook monitor settings come last. Who we are includes "The thing that hurts", written in the user's words.

*Which topics does the playbook address?*
The sales-side playbook (company as vendor) and the purchasing-side playbook (company as customer) both cover Limitation of liability, Indemnification, Data protection, Term and termination, Governing law and venue, and "The one thing". Purchasing entries state what the company accepts from vendors rather than what it offers customers.

*How is a clause recorded?*
A clause such as limitation of liability lists the standard position, the never-accept positions, the accepted carveouts and the acceptable fallbacks, meaning what signed agreements show the team really accepts. Any delta between stated and actual positions in the seed documents, the agreements the user shared, gets a note. Governing law and venue are the exception, sorted into Preferred, Acceptable, Escalate and Never.

*What happens when an integration is missing?*
Four fallbacks are listed. Lacking a CLM (contract lifecycle management system) like Ironclad or Agiloft, record-keeping is manual and renewal-tracker uses a local register. Lacking e-signature like DocuSign, the user handles signature routing outside the plugin. Lacking Drive, SharePoint or Box storage, the user uploads agreements for each review. Lacking Slack, alerts and stakeholder summaries are delivered inline instead of posted.